A student training as a paralegal asks her instructor why injury cases eat so much staff time before anyone reaches a courtroom. Anthropic's case study of EvenUp gives a clear picture. A personal injury case runs on documents: demands, negotiation sheets, discovery responses and medical summaries. Each has to be formatted correctly, factually airtight and toned to match the firm. Before EvenUp, producing them was entirely manual. Paralegals at an Ohio-based firm built medical chronologies and totaled bills by hand, which took 8 to 15 hours for each case. Emre Yamangil, Principal Machine Learning Engineer at EvenUp, described a paralegal with a highlighter working through records that were weeks late and out of order. "The same visit could be documented three different ways by three different providers," he said.